Timing is flexible for Delete file when the target is a file that Claude gave a user in claude.ai: the Compliance API (Claude Enterprise only) accepts the `claude_file_` ID before or after the chat is deleted. The call is not held back by other uses, so it deletes the file even if another chat or project uses it, and the delete is permanent. For a file that is already deleted, the endpoint returns 404.